**Holding Claude to a specific result**

A team may need a migration done by quarter end, or a queue that stays under a day old. Claude can be given that result to look after: it monitors whatever bears on the result, takes action where it is able to move things, and hands anything requiring a decision to the user along with a recommendation. Claude Tag describes this as owning an outcome, one kind of standing responsibility, meaning a job Claude pursues in a channel without waiting to be asked.